# Porting guide: moving a Claude tool runner script from PHP to Ruby

A team rewriting a PHP script in Ruby can keep using the tool runner, the beta SDK helper that loops between Claude and your tools, because both SDKs include it. Three things change shape.

## The tool definition

PHP builds a tool as one object of class `Anthropic\Lib\Tools\BetaRunnableTool`. Its `definition` is an array holding `name`, `description` and a hand-written `input_schema`, and its `run` argument is the closure that does the work.

```php
$greet = new BetaRunnableTool(
    definition: [
        'name' => 'greet',
        'description' => 'Greet a person by name.',
        'input_schema' => [
            'type' => 'object',
            'properties' => ['person' => ['type' => 'string']],
            'required' => ['person'],
        ],
    ],
    run: fn (array $input): string => "Hello, {$input['person']}",
);
```

Ruby replaces that object with a subclass of `Anthropic::BaseTool`. The description moves to `doc`, the parameters move to a class named by `input_schema`, and the closure becomes `call(input)`. The Ruby SDK produces the JSON schema for you.

```ruby
class GreetInput < Anthropic::BaseModel
  required :person, String, doc: "Who to greet"
end

class Greet < Anthropic::BaseTool
  doc "Greet a person by name"
  input_schema GreetInput

  def call(input)
    "Hello, #{input.person}"
  end
end
```

## Creating and reading the runner

| Step | PHP | Ruby |
|---|---|---|
| Method | `$client->beta->messages->toolRunner(...)` | `client.beta.messages.tool_runner(...)` |
| Model | `model: Model::CLAUDE_OPUS_5_6` | `model: Anthropic::Model::CLAUDE_OPUS_5_6` |
| Token limit | `maxTokens: 1024` | `max_tokens: 1024` |
| Tools | `tools: [$greet]` | `tools: [Greet.new]` |
| Loop | `foreach ($runner as $message)` | `runner.each_message` with a block |
| Text check | `$block instanceof BetaTextBlock` | `block.is_a?(Anthropic::Beta::BetaTextBlock)` |

Both methods also take `messages:`. The Ruby `tools` list holds instances, so remember `.new`. In PHP, text is read with `$block->text`, and a tool call is recognized with `instanceof BetaToolUseBlock` and named by `$block->name`. Ruby reads text with `block.text`.